Nobody on the team recognizes one of the certificate authorities (CAs) listed for their Claude Enterprise MCP tunnel. It might simply be an older CA that one install is still serving, or it might be a sign of compromise. Even after an Owner revokes it, a CA with no explanation means the team must also follow the response for a compromised MCP tunnel. The first move, made with an Owner, is the "Revoke an unused certificate" procedure, which checks for the old-CA case before anything else.